Early in an effort to raise a Claude app's eval score, nobody yet knows which part of the app holds the available gains. Another phrasing of a sentence that has already been edited says little about that. Changing an API parameter, or rewriting how a tool is described, tests a separate part of the app and can reveal headroom elsewhere. In the hill-climbing loop of change, run and compare, this is called trying a different lever, and the exploration can justify a round.